**Q: Our ZDR workspace has served a marked customer for weeks without a single error. Can I take that as proof they're still approved for zero data retention?**

Error-free traffic proves nothing here. Anthropic can decline or withdraw zero data retention (ZDR) for an end customer your platform marked, and the Claude Platform workspace for ZDR traffic might keep serving that customer with no error. Track the customer's status on a schedule instead. It's in `programs.efs.status` (`Programs.Efs.Status` in C# and Go), because ZDR shares its mark with Enterprise Frontier Safeguards (EFS). The status doesn't show every refusal, so also stop ZDR for a customer whenever Anthropic tells you to.